Servers in a self-hosted Claude Managed Agents deployment on PostgreSQL (`store.backend: postgres`) can receive their database privileges from the migrations themselves. This helps when a separate role executes `migrate`: naming the role that the servers connect as makes each migration grant it what it needs. No role is named by default. On Kubernetes, the name goes in the chart's `migrate.grantTo`. Elsewhere, it goes in `store.migrate_grant_to` (`CMA_STORE__MIGRATE_GRANT_TO`).